Shoppers on a furniture site often close the help panel before Claude has answered. The developer cancels the pending call each time, yet his logs show the request finishing in the background anyway.

That was how the Anthropic Java SDK behaved before version 3.19.0. Released on 2026-12-09, 3.19.0 changed what happens when the `CompletableFuture` returned by an asynchronous API method is canceled: the SDK aborts the HTTP request in flight, sends no further retry, and closes a response that still arrives.

```java
// future came from an asynchronous API method
future.cancel(true);
```

Two conditions apply. The behavior needs Java 9 or later. It also depends on a real cancellation, because `orTimeout` and `completeExceptionally` still leave the request running. A timeout built on `orTimeout` therefore does not stop the call to the Claude API.